**Flag File or Configuration File: Two Ways to Switch a Claude Code Hook On**

Claude Code hooks are scripts that run in response to events. The hook-development skill in the plugin-dev plugin (repository anthropics/claude-plugins-official) shows two patterns for a temporarily active hook, meaning one that activates only under a condition.

The flag-file pattern tests whether a file exists:

```bash
FLAG_FILE="$CLAUDE_PROJECT_DIR/.enable-strict-validation"

if [ ! -f "$FLAG_FILE" ]; then
  exit 0
fi

input=$(cat)
# ... validation logic ...
```

The configuration pattern reads a value from JSON:

```bash
CONFIG_FILE="$CLAUDE_PROJECT_DIR/.claude/plugin-config.json"

if [ -f "$CONFIG_FILE" ]; then
  enabled=$(jq -r '.strictMode // false' "$CONFIG_FILE")
  if [ "$enabled" != "true" ]; then
    exit 0  # Not enabled, skip
  fi
fi

input=$(cat)
# ... hook logic ...
```

A missing file has opposite effects in the two scripts. Without the flag file, the first script exits with 0 and validates nothing. Without the configuration file, the second script bypasses its check and goes on to the hook logic. It skips only when the file exists and `strictMode` is not "true".

Both scripts put their variables in double quotes, as in `"$FLAG_FILE"` and `"$CONFIG_FILE"`. The skill advises quoting every bash variable in a hook, writing `echo "$file_path"` and `cd "$CLAUDE_PROJECT_DIR"`, and it labels unquoted forms such as `echo $file_path` an injection risk.

The skill names four uses for conditional hooks: turning on strict validation only when needed, temporary debugging hooks, project-specific behavior, and feature flags for hooks. It also recommends describing the activation mechanism in the plugin README so that users know how to enable and disable the hook.